A downloaded, synchronized copy is what an agent works with when its Claude Managed Agents session runs in a sandbox you host and has a memory store (beta) attached. The memory directory there isn't mounted live. The component that fetches each store ahead of the agent's tools running, and afterwards keeps the copy and the store in sync, is the environment worker. This combination of self-hosted environments and memory stores is unavailable on two platforms: Claude Models on Google Cloud (Anthropic managed) and Claude Platform on AWS.